**Q: Our code lives on a self-hosted GitHub Enterprise Server, not github.com. How do I point the GitHub connector in Claude Desktop on 3P at it? Ours also listens on a custom port, if that matters.**

Use the `host` string in the GitHub entry of `managedMcpServers`. Leave it blank for github.com, and for GitHub Enterprise Server set it to your instance's base URL.

The port does matter. A `host` that includes a port requires a `clientId`, the client ID of a GitHub OAuth app with device flow enabled. You cannot rely on the GitHub CLI sign-in that applies when `clientId` is blank. An entry for your case looks like this:

```json
{
  "name": "github",
  "server": "github",
  "host": "https://github.example.com:8443",
  "clientId": "YOUR_CLIENT_ID"
}
```